Working interactively with Claude Code in a terminal or IDE, or chatting with Claude on web, desktop, or mobile, still counts against a subscriber's plan usage limits after June 15, 2026. None of that activity is paid for by the allowance that eligible Pro, Max, Team, and Enterprise users claim for Claude Agent SDK usage. Claude Cowork and other features that draw from usage credits are also outside that allowance, the Agent SDK monthly credit.